**Serving Claude apps gateway over HTTPS in production**

Plain HTTP isn't refused by Claude apps gateway, so a production deployment has to arrange HTTPS for its public address deliberately. The identity provider (IdP) that signs developers in must also be on HTTPS in production, and the `Strict-Transport-Security` header belongs at the ingress. TLS can end at an ingress that sits ahead of replicas speaking plain HTTP, or it can end at the gateway's own listener, configured with `listen.tls`. Whichever layout is chosen, set `listen.public_url`.